The first agent at a logistics startup fixes bugs nicely, and product lead Anselm now has a wish list. It should ask before certain actions, write a log entry around every tool call, carry a conversation over several turns, and look things up in the shipments database.

Each wish maps to a way of extending a Claude Agent SDK agent in Python or TypeScript. Permissions control what the agent can do and when it needs approval. Hooks run custom code before or after tool calls, which is where the logging belongs. Sessions are for multi-turn agents that maintain context. MCP servers connect the agent to databases, browsers, APIs and other external systems, so they cover the shipments lookup. The options object has an `mcpServers` setting for them, in its TypeScript spelling.